# Ordering puzzle: four commands before an Admin API request

An administrator wants to list service accounts in the Claude Admin API, an endpoint that rejects API keys and requires an `org:admin` OAuth token. Put these lines in order.

```bash
# A
export ANTHROPIC_AUTH_TOKEN=$(ant auth print-credentials --profile admin --access-token)
# B
ant profile set base_url https://api.anthropic.com --profile admin
# C
unset ANTHROPIC_BASE_URL
# D
ant auth login --profile admin --scope "org:admin" --base-url https://api.anthropic.com
```

**Answer: D, B, C, A.**

D comes first. It logs in under a profile reserved for elevated access, which keeps routine commands away from the admin scope. B follows because `--base-url` is not enough when `admin` already exists: an existing profile retains whichever base URL its first login used. C precedes A because a proxy or gateway named in `ANTHROPIC_BASE_URL` would otherwise receive the admin token. A prints the profile's access token and stores it in the shell.

The request itself, sent with curl, needs a version header like every other curl request to this API:

```bash
curl https://api.anthropic.com/v1/organizations/service_accounts \
  -H "authorization: Bearer $ANTHROPIC_AUTH_TOKEN" \
  -H "anthropic-version: 2026-10-21"
```

**Follow-up: the request returns 401 later in the day. Which line is repeated?** Line A. The token is short-lived, and running the export again is the remedy.

**Follow-up: what does C leave behind?** Calls from this shell skip the proxy or gateway until the variable is set again. After the admin work, restore it if it had a value, or close the shell.